**What a spending commitment covers, and what it does not**

A finance controller is drafting next quarter's budget. His company has committed spend with Anthropic and holds some credits. He wants to know how much of a new Claude-powered tool's cost those can absorb.

The tool is Major, and the relevant feature is linked billing (beta), in which a customer billed directly by Anthropic links its Claude Platform organization in Major so that Anthropic bills the Claude usage there. Major's Claude Marketplace listing gives two ways to pay for that usage: draw on an existing Anthropic commitment, or pay as you go.

Two limits apply. Some credits can't be used, so he should not assume the company's credits will count. Any subscription that Major charges is billed separately. His budget therefore needs to treat Claude usage and any Major subscription as distinct items.